**Solo developer, want to prototype this weekend: Fable or Mythos?**

*Two 5.2 names and I don't know which one I can actually call.*

Use Claude Fable 5.2. It needs no access approval on the Claude API, and it is also available on Amazon Bedrock (`bedrock-runtime`), Claude Platform on AWS, Claude Models on Google Cloud (Anthropic managed and Google managed), and Microsoft Foundry.

Claude Mythos 5.2 has the same capabilities, so you aren't giving any up. It is limited to organizations verified through Anthropic's verification programs, such as the Cyber Verification Program. An organization that wants it applies to the program that covers its use case or contacts its Anthropic account team.